**Q: I work in finance, and we bill software costs back to the departments that use them. Can I get data for Claude's Excel and Word add-ins that's detailed enough for that?**

Ask your Claude administrator for the CSV exports from the usage analytics dashboard in the admin console. They cover Team and Enterprise plan usage and break spend down per seat and per surface. That breakdown makes them suitable for chargeback, which is the internal billing you describe, and for financial reconciliation of Claude for M365 costs (Claude for Excel, PowerPoint, Word, and Outlook).

Confirm how your staff connect before relying on them. The exports apply only when users sign in directly with their Claude accounts. For connections through Amazon Bedrock, Google Cloud Vertex AI, Microsoft Foundry, or an LLM gateway, use the cloud provider's billing console and the gateway's logging.